# Scorable, clipped and failed attempts in a Claude eval

Not every attempt in an eval ends with an answer that can be judged, and the `/claude-api build-eval` layout treats three endings differently so that the score reflects the model's work.

A complete response gets a `results.jsonl` row with `status` set to `ok`. A response that stopped at `max_tokens` still gets a row, marked `truncated`. The report counts those rows but computes its means without them, since an unfinished answer has not been shown to be wrong.

The third ending is an attempt that produced nothing scorable: the API kept erroring after retries, a tool threw an exception, the wall-clock ceiling expired, the grader crashed, or the served model did not match the requested one. Each such attempt adds a line to the `errors.jsonl` sidecar giving its failure class and retry count, along with `model` and `usage` when the call did complete. The report places the number of errors for each variant next to its number of cases.

These failures stay out of `results.jsonl` for two reasons. Resume decides what is finished by looking at the `(case, rep)` key, meaning a case and its repetition number, so a failure row there would block the case from ever running again. The row would also count an infrastructure fault as a model failure.

To see why a case ended as it did, open its trace, `traces/<id>_rep<k>.json`. The file is a JSON list of turns shaped `{role, content, thinking?, name?, attachments?}`, where the question marks denote optional fields. Each turn's `role` is `system`, `user`, `assistant`, `tool_call` or `tool_result`.